**I planned to keep one week of Claude request logs from Bedrock and drop the rest. Is seven days enough?**

Seven days is shorter than Anthropic advises. For Claude on Amazon Bedrock, Anthropic recommends logging your activity on at least a 30-day rolling basis, so the most recent 30 days or more are always covered. That window serves two purposes: understanding your activity and investigating any potential misuse. You can capture the records with Bedrock's invocation logging service, which logs the prompts and completions associated with your usage. Enabling that service does not give AWS or Anthropic any access to your content.